Connecting Claude to a Grafana Cloud stack does not require self-hosting anything, by the account given in the Claude marketplace. The connection runs over one MCP endpoint that is already hosted, described as "a single hosted MCP endpoint with no self-hosting required." That wording comes from the marketplace listing of the Grafana Cloud plugin.